**Two hostnames to add for a blocked browser check**

Users behind a strict outgoing filter may be unable to finish signing in to claude.ai or Claude Console, even after an administrator has permitted every inbound Anthropic IP range. A possible cause is the browser check loaded at sign-in, which comes from a host that Anthropic's addresses don't cover. That check is served by hCaptcha, and permitting both `hcaptcha.com` and `*.hcaptcha.com` lets it through. It is one example of the resources that these two products fetch from other hosts.